**Timeline of a lead-triage session that starts with one word**

This sequence follows the instructions of lead-triage, the HubSpot lead-ranking skill in Anthropic's small-business plugin.

1. **The owner types "pipeline."** With no qualifier attached, Claude holds off on scoring and asks whether the owner wants a quick pipeline overview (deal stages plus total value) or a prioritized call list. The owner picks the call list.

2. **The list is built.** Scored leads are sorted by composite score in descending order, and volume sets the length: every lead at 10 or fewer, the top 5 at 11–30, the top 8 above 30. Name, company, score, a one-paragraph talking point and a summary of last activity appear for each. Leads whose engagement signals are all older than 30 days are marked stale, to be approached as cold outreach.

3. **Drafts are offered.** Claude asks, "Draft follow-ups for any of these?" Each selected lead gets one email in the owner's voice, taken from the shared voice profile, and the email is displayed without being sent. A missing profile prompts a request for three emails the owner was happy with. If the owner declines, the drafts are plain and neutral and Claude says they are un-voiced, never making up a personality. If Mail is unavailable, subject and body arrive in chat for pasting.

4. **The triage board is rendered.** This HTML artifact follows the short chat answer and never replaces it. Styled by `../../shared/artifact-style.md`, it is a ranked table with composite scores in mono, a good / warn / critical urgency pill on each row, and talking points beneath each lead. When the flat-score path has fired, meaning scores spanned less than 10 points, the page says so and the pills go neutral.